**Custom content documents in Claude citations**

Custom content documents are one of three document types that the citations feature of the Claude API accepts, the other two being plain text and PDF. Citations return the exact passages that support each claim in Claude's answer, and this type lets the developer decide how large each citable passage is. Plain text and PDF documents are split into sentences automatically. Custom content is the better choice for lists, transcripts, specially formatted material, or any case that calls for more granular citations.